**We have a parent-organization key. Can one request pull the Access Transparency transparency logs for all our child orgs?**

No. On the transparency log endpoints (beta, Claude Compliance API), a request always targets a single organization's log. A parent-organization-level key has to send the `organization_id` query parameter every time, naming one child, and leaving it out produces a `400`.

```bash
curl --fail-with-body -sS \
  "https://api.anthropic.com/v1/compliance/transparency_log/checkpoint?organization_id=$CHILD_ORG_UUID" \
  -H "x-api-key: $ANTHROPIC_COMPLIANCE_ACCESS_KEY" \
  -H "anthropic-version: 2026-10-21"
```

Organization-level keys can omit the parameter and read their own log. If they do send it, the value has to be the key's own organization. Both identifier styles work: the tagged `org_...` ID or the organization UUID.